Degrees of freedom, in Agent Skill authoring, describe how much latitude a Skill's instructions leave to Claude. There are three levels. High freedom uses text-based instructions, medium freedom uses pseudocode or scripts with parameters, and low freedom uses specific scripts with few or no parameters. The author picks a level by matching how specific the instructions are to two properties of the task: its fragility and its variability.